**A workspace cleanup that would cut off customer tokens**

An admin tidying a Claude organization might archive a workspace that looks finished after a migration begins. If that workspace is where an app's customer access tokens ran, the archive revokes those customers' OAuth tokens. Linked billing (beta), which charges a product's Claude usage to each customer's own Claude organization, calls that workspace the app's default workspace. When an app switches to a different one, the old workspace stays unarchived through the first five steps. The sixth step, archiving, is optional and applies only if nothing needs the workspace anymore.